**The 10-minute limit when connecting a claude.ai connector**

Ten minutes is the longest Claude Code waits for you to connect a new connector on claude.ai. During that time it checks claude.ai on its own and stops as soon as the MCP server is connected, and hitting Enter makes it look right away. Someone who needs more time can finish on claude.ai at their own pace and then rerun the command. This waiting behavior belongs to `claude mcp add --web`, available from v2.1.330 on Pro, Max, and Ultra plans and from v2.1.332 on Team and Enterprise plans.